**Claude Opus 5.5 Compared with Claude Opus 5**

Anthropic describes Claude Opus 5.5 partly by how it differs from Claude Opus 5. The table lists the differences in price and speed, with prices given per million tokens.

| Measure | Claude Opus 5.5 | Change from Claude Opus 5 |
|---|---|---|
| Input | $4 | 20% less |
| Output | $20 | 20% less |
| Cache reads | $0.20 | 60% less |
| Output generation speed | — | more than 30% faster, according to Anthropic |

The reductions are uneven. Input and output prices each fell by a fifth, while cache reads, which are input tokens served from a cache, fell by three-fifths. On Claude Opus 5.5, a million cache-read tokens cost one-twentieth as much as a million ordinary input tokens. Cache-read pricing varies from model to model, so neither the $0.20 figure nor that ratio should be carried over to other Claude models.

For the total cost of running the model, Anthropic gives a separate estimate: about 40% less than Opus 5 on typical workloads.

Anyone moving a workload from Opus 5 to Opus 5.5 should also know how thinking, the model's reasoning, is controlled. Claude Opus 5.5 offers no way to switch it off. Developers omit the `thinking` field from requests and use `effort` to set the depth of thinking.